Two circumstances allow Anthropic to keep Claude API data whatever arrangement an organization has signed. One is a legal requirement. The other is a flagged chat or session, whose inputs and outputs Anthropic may hold for as long as 2 years. Both apply under zero data retention (ZDR) and under HIPAA readiness, and the flags in the second case come from Anthropic's automated trust and safety systems.